**Three notches by default: scrolling in the Claude beta browser toolset**

Three scroll-wheel notches is the default distance when the browser toolset of the Claude beta Messages API scrolls a page; the optional `scroll_amount` can set any amount between 1 and 10 instead. Four directions are available through `scroll_direction`: `"up"`, `"down"`, `"left"` and `"right"`. The position has to be given as a coordinate `target`, and a `tab_id` may be added. These fields make up `BetaBrowserScrollInput`, the input of the `scroll` action.

Input relying on the default amount:

```json
{
  "scroll_direction": "right",
  "target": { "type": "coordinate", "x": 250, "y": 180 }
}
```